Replacing Zoom's standard gallery view with a custom video layout is the job of immersive mode, part of the Layers API in the Zoom Apps SDK. A worked guide titled "Layers API - Immersive Mode" covers it, and that guide ships among the examples of the zoom-apps-sdk skill. The skill belongs to the Zoom plugin for Claude, found under `partner-built/zoom-plugin` in Anthropic's knowledge-work-plugins repository on GitHub.